Skill and plugin scanning on Claude Enterprise plans checks third-party skills and plugins uploaded by a member or an owner for malicious content. Its coverage includes standalone skills, plugins, the skills bundled inside a plugin, and hooks when they ship as part of a plugin. MCP (Model Context Protocol) servers aren't scanned at this time. Skills shared through a connected MCP server are also outside its scope, and they follow the same trust model as other MCP tools.